**A successful request with no sandbox on Amazon Bedrock**

Do not resend messages that a Managed Agents session on Amazon Bedrock accepted just because its sandbox failed to start, since those messages are retained. The situation arises when the send request returns without waiting for the sandbox, so a failed start does not turn into a failed request. The beta Send Events endpoint, `POST /anthropic/v1/sessions/{session_id}/events`, works this way in any session that has an `s3_mount` or `s3_object` resource.